`$.ui.open`, `$.ui.copy`, and `$.ui.notify` each take a differently shaped stub in a Claude Code mod test. Stubs are hooks registered with `on`, named without the `$.`, whose `value` is what the call resolves to in the mod. Inside the `ui.notify` stub, `e.text` carries the text and `e.title` the title.

```typescript
on('ui.open', () => ({ value: { isPlaced: true } }))
on('ui.copy', () => ({ value: { isCopied: true } }))
on('ui.notify', () => ({ value: { isSent: true, channel: 'terminal_bell' } }))
```